To avoid counting an event twice, the developer of a crossword app's internal usage report adds one second to the end of each hour before fetching the next batch of Claude organization events. A reviewer points out that this leaves a one-second hole.

The Compliance API Activity Feed needs no such adjustment. In window polling, `created_at.gte` includes its timestamp and `created_at.lt` excludes its own, so one boundary value can close a window and open the next. Reuse the previous `lt` value, untouched, as the next `gte`:

```text
window 1: created_at.gte=2026-04-20T07:00:00Z  created_at.lt=2026-04-20T08:00:00Z
window 2: created_at.gte=2026-04-20T08:00:00Z  created_at.lt=2026-04-20T09:00:00Z
```

An activity stamped exactly 08:00:00Z belongs to window 2 alone. Clean tiling does not recover an activity indexed after its window closed. For those, deduplicate on the activity `id` and either overlap windows by a few minutes or re-query older windows periodically.